**We're a Prometheus shop. Can we get metrics out of self-hosted Claude Managed Agents, and does the server hold any history that we could backfill from?**

Yes to metrics, no to history. A Prometheus endpoint can expose metrics. It's off by default, and its default address is `localhost:9464`.

The server records no traces or metrics until you turn them on with the standard OpenTelemetry environment variables, and it sends them only where those variables point. There's nothing to backfill, since the server keeps no log files and stores no traces or metrics. Your log pipeline, collector, and tracing backend determine how long all three are kept.